**The Anthropic Ruby SDK drops `Authorization` on cross-origin redirects**

The Anthropic Ruby SDK removes the `Authorization` header when it follows a redirect to another origin. A redirect from `http` to `https` on the same host counts as another origin. In the Ruby release that uses Claude API version `2026-10-21`, the API key is sent as `Authorization: Bearer <key>` instead of in `X-Api-Key`, so the key is now dropped on these redirects too.